A language-learning app produces short drills with Claude Haiku 4.5 on Claude API version `2023-06-01`. Its requests set a thinking budget, begin the assistant's reply with a few fixed words, and adjust randomness. The developer upgrades to Claude Haiku 5.5 and gets a 400.

Each of those three habits triggers the error on Claude Haiku 5.5. It rejects `thinking: {type: "enabled", budget_tokens: N}`. It rejects an assistant prefill, meaning the opening words of the reply supplied in the request. It also rejects a non-default `temperature` or `top_p` and any `top_k`, and on API version `2026-10-21` any value of any of the three fails. The developer strips all of these from the request.

The old code worked because Claude Haiku 4.5 accepts `budget_tokens` and prefill on every API version, and the sampling parameters on `2023-06-01` only.